Removing a credential from a Claude Tag bundle is permanent, and the secret goes with it. The request is `DELETE /bundles/{bundle_id}/credentials/{id}`, and the same URL reads the credential without its secret on `GET` and updates it on `POST`. Domain entries, which allow or block hosts, work alike at `/bundles/{bundle_id}/domains/{id}`. Dropping the `{id}` gives the collection, where `GET` returns the list and `POST` creates an item. OAuth sign-ins and similar types are read-only in this interface, the beta Claude Tag API for Claude Enterprise organizations, based at `https://api.anthropic.com/v1/organizations/claude_tag`.